When one response does not hold all of a Claude Enterprise tenant's RBAC (role-based access control) Groups, the caller continues by copying the `next_page` token out of that response and sending it back. The token goes into the optional string query parameter called `page` on `GET /v1/organizations/rbac_groups`, the beta List RBAC Groups endpoint of the Claude API, which only Claude Enterprise organizations can use. Here the shell variable `NEXT_PAGE` holds the token:

```bash
curl "https://api.anthropic.com/v1/organizations/rbac_groups?page=$NEXT_PAGE" \
    -H 'anthropic-version: 2026-10-21' \
    -H "Authorization: Bearer $ANTHROPIC_API_KEY"
```